# Decision Guide: Will Prompt Caching Help Your Claude Application?

Prompt caching lets Claude reuse computational work from previous requests, which makes responses faster and text generation cheaper. Whether an application gains from it comes down to two questions.

**Does the application send the same content more than once?**
The cache requires exact matches. It is useful only when identical content goes to Claude repeatedly. This condition is less restrictive than it sounds, because exact repetition happens extremely frequently in conversational applications and document analysis workflows. An application whose requests never repeat content has nothing for the cache to reuse.

**Do the repeats come close together?**
The cache has a short lifespan. The Claude Academy course "Claude with Google Cloud's Vertex AI" states that it only lives for 5 minutes, so the repeated content needs to come back within a short timeframe.

| Usage pattern | Fit for prompt caching | Reason |
|---|---|---|
| A user asks several questions in a row about one document | Strong | The same document is referenced frequently |
| A chat in which the user keeps replying | Strong | Earlier messages are sent again in follow-up requests |
| Someone iterates on similar prompts in quick succession | Strong | Content recurs within a short timeframe, and the exactly repeated content is what benefits |
| Every request carries entirely new text | None | No content matches |
| The same document is sent once a day | None | The gap is far longer than the cache's lifespan |

Answering yes to both questions places an application in the group where prompt caching is particularly valuable: users returning to the same documents, continuing conversations, or refining prompts over a short period.